Additional requests can pass through an organization's LLM gateway when Claude Desktop runs in Auto mode, and they are paid for in the same way as other usage. They occur on devices with the model provider's review switched off, or when no verdict (the provider's decision on an action) comes back and another reviewer takes over. The sender is Claude Code's built-in safety check, which does this only until its end date of February 16, 2027.